A bedtime-story app wants every tale to open with "Once upon a time," so its developer types those words into the model's own side of the conversation and lets Claude Haiku 4.5 carry on from there.

That technique is called assistant prefill: ending `messages` with an assistant turn for the model to continue. It needs replacing when the app moves to Claude Haiku 5.5, where the final entry in `messages` should be a user turn. The developer deletes the trailing assistant message and states the wish in the user's message:

```json
{
  "model": "claude-haiku-5-5",
  "max_tokens": 16000,
  "messages": [
    {
      "role": "user",
      "content": "Tell a story about a sleepy otter. Begin with: Once upon a time"
    }
  ]
}
```

Any other Messages API call in the app that finishes on an assistant turn needs the same edit before it targets `claude-haiku-5-5`.